A nonprofit's engineering team plans to retire an old donor-database connector. Their spreadsheet of Claude's packaged workflows lists what each one does, who maintains it and which version is live. It cannot tell them which workflows would break without the connector, or when any of them was last tested.

Those workflows are Agent Skills (a `SKILL.md` file plus bundled files), and the spreadsheet is an internal registry with two fields missing. Alongside purpose, owner and version, each entry should record:

- **Dependencies:** the MCP servers, packages or external services that the Skill requires
- **Evaluation status:** the date of the last evaluation and its results

With dependencies filled in, the team can filter for every Skill that needs the retiring connector. Evaluation status shows which Skills are due for a rerun, since evaluations should be repeated periodically to detect drift or regressions.